SEP-1319 (created 2025-08-08, status Final), which decoupled request payloads from RPC method definitions in the Model Context Protocol (MCP) specification, named hindered maintainability as one motivation. Data structures defined inline within an RPC method could not be reused by other methods. The outcome was redundancy, and future updates to the protocol became more complex and more error-prone. Standalone, named schemas were the proposal's answer.